Why does the agent keep aiming its first push at the wrong place? A developer of a parking meter payment service noticed the pattern: the agent finishes an edit, tries a branch that isn't permitted, gets refused, and only then learns where it may push. Her settings allow `refs/heads/agent/`, so she assumed the agent had been told.

A self-hosted Claude Managed Agents server names the allowed branches to the agent only after it refuses a push. Until then, the server hasn't given the agent that list. The remedy is to state the target branch in the prompt, choosing one that `git.allowed_push_refs` covers:

```text
Correct the rounding in the fee calculator, then push your changes to the branch agent/fee-rounding.
```